Linked billing, organization-only apps, invoiced billing, and an EU default workspace are the special cases for publishing a Sign in with Claude OAuth app (beta). An app that also offers Linked billing follows the Linked billing test-and-publish steps, with the sign-in rules still applying. An organization-only app needs no review to go live. With invoiced billing, the app is live on publishing, and changes need no review. From an EU default workspace, the Claude Console can't send reviews, so contact Anthropic support.